Running R in Anthropic's cloud with Claude Science, or installing a package there that isn't already present, depends on one setting: **Use the internet while making files**, shown as **Allow network egress** in some accounts. Members of Team and Enterprise plans need an Owner for it, because the Owner controls it. Common scientific packages such as NumPy, pandas, SciPy, and Matplotlib are already available in the cloud. If you're unsure about another package, ask Claude in the chat.